For event delivery, the partner-built Zoom plugin for Claude offers a choice of two skills: the query is routed to either `zoom-webhooks` or `zoom-websockets`. Live media and transcripts take a separate route, ending at the `zoom-rtms` skill. These assignments come from "Interview Answer: Routing with zoom-general", the reference file in the anthropics/knowledge-work-plugins GitHub repository that describes how the `zoom-general` triage skill hands work to specialized skills.